Restaurant owners using a menu-costing agent complain that it double-checks supplier prices long after the numbers are settled. The developer considers pasting "HURRY" into the system prompt. Anthropic tested a different wording on Claude Opus 5.5 over the Claude API, in runs on September 24, 2026. The sentence goes at the end of the task in the agent's first `user` message, after a blank line:

```text
Find current wholesale prices for the ingredients on this menu.

Time matters here: do not spend time that can be avoided, and the earlier a correct result is obtained, the better.
```

If a lead agent starts helper agents, the same sentence also closes each helper's brief. Anthropic measured it together with a second change, an elapsed-time clock such as `[elapsed 252s]` added before every request, so the measured results describe the pair. The system prompt stays as it is.